# When the Claude Code sandbox can't start

Claude Code can isolate the Bash commands Claude runs from your filesystem and network, which you turn on with `sandbox.enabled`. Turning it on doesn't guarantee that it runs. At startup, Claude Code checks whether the platform supports the sandbox and whether its dependencies are present, such as `bubblewrap` and `socat` on Linux and WSL2. The Boolean setting `sandbox.failIfUnavailable` decides what a failed check leads to.

**With `false`, the default, or with the key unset.** Claude Code can carry on and run commands unsandboxed. Native Windows in strict sandbox mode behaves differently. In that mode, which turns off retries outside the sandbox, Claude Code refuses PowerShell commands apart from some excluded ones.

**With `true`.** If `sandbox.enabled` is also `true` and the startup check fails, Claude Code exits with an error. Two qualifications apply:

- In an Anthropic-hosted environment, Claude Code can start regardless and run commands unsandboxed.
- When the check passes but the sandbox then fails to initialize, there is no exit. The session runs, and Claude Code refuses every sandboxed command.

Organizations that require sandboxing can deploy both keys to managed machines:

```json
{
  "sandbox": {
    "enabled": true,
    "failIfUnavailable": true
  }
}
```

Placed in `managed-settings.json`, this configuration has a cost. The sandbox runs on macOS, Linux, and WSL2, and on a platform it doesn't support, Claude Code won't start while the key is on. The key isn't restricted to managed settings. Any settings file accepts it, although project and local settings are subject to limits.